Brand guidelines, style guides, messaging frameworks, templates and conversation transcripts are the five kinds of material sought during brand discovery in the Brand Voice plugin, which Tribe AI built for Claude Cowork. The places searched for them are the user's connected platforms among Slack, Granola, Gong, Figma, SharePoint, Box, Google Drive, Confluence and Notion. The slash command that runs this search is `/brand-voice:discover-brand`.